An online grocery service has just archived the Claude Enterprise MCP tunnel for its order system after a host break-in. Before archiving, that tunnel's page displayed "Use connect tokens for this tunnel." The developer asks whether the company's other tunnels need attention before the response moves on.

They do. Each tunnel must be checked before continuing in two cases:

* An Owner's account could be compromised as well. That account gets secured first.
* A cluster or host could be exposed, and the tunnel's page showed either "Use connect tokens for this tunnel" or a **Beta token**.

The grocery service matches the second case. One of its tunnels runs a release before 3.0.0, which needs special handling: the team asks its Anthropic account team for the check and leaves every certificate unrevoked until then.